A session that was created while its agent had dynamic workflows enabled keeps them enabled even after a developer disables them on the agent. The reverse also holds: enabling workflows on the agent doesn't reach a session created while they were off. In Claude Managed Agents (beta) this happens because each session takes a copy of the agent's `workflows` setting at creation, and subsequent changes to the agent leave existing sessions as they were.